**Reading the active effort level from a hook or Bash command**

A hook script that needs to know which effort level Claude Code is running at has had two ways to find out since version 2.1.133, released May 7, 2026. It can parse its JSON input for the `effort.level` field or check its environment. Commands that the Bash tool runs were given the environment route too. The variable to read in either case is `$CLAUDE_EFFORT`:

```bash
printenv CLAUDE_EFFORT
```